**An auditor-minded colleague insists every number in our project cost report is provisional. Is all of it really subject to reshuffling?**

Only a narrow slice is. In Claude usage and cost reports by project (beta, header `analytics-usage-cost-2026-08-24`), what matters is when the usage got its project. If a project was assigned at the moment the usage occurred, the usage stays in that project.

The part that can move meets two conditions together: it had no project when it occurred, and it dates from before December 15, 2026 (UTC). Unassigned usage from that date onward doesn't move either, because it remains in the rows with no project. So your colleague is right about older unassigned usage and wrong about everything else.